**Our company runs Claude Desktop on Amazon Bedrock and we're switching to Claude Enterprise. Do people lose their chat history and projects?**

No. An organization can migrate Claude Desktop from a cloud provider such as Amazon Bedrock to Claude Enterprise and keep each user's local chats, sessions, projects, tasks, and skills. IT first changes the Claude Desktop configuration. After that change, each user's work migrates when they sign in to Claude Enterprise on the same computer, so have people sign in on the machine where their earlier work is stored. Some items need an extra step (skills migrate only after you turn on the skills settings), and some, such as remote connectors and live artifacts, don't migrate at all.